A drone-mapping app stitches aerial photos into a site map, which takes many minutes. Its developer wants to tell Claude "working on it" now and deliver the map link later, so the first reply says exactly that in plain text.

Async tools in the Claude Messages API let one call take several results, but only if its first `tool_result` is a running result:

```json
{"type": "tool_result", "tool_use_id": "<id of the call>", "status": "running", "content": [{"type": "text", "text": "Stitching started"}]}
```

Wording doesn't decide this. Without `status`, that first result is final whatever its `content` says, the call was never async, and the map link later fails with ``unexpected `tool_use_id` found in `tool_result` blocks``. The tool must be a custom tool that the request defines, `tools` needs the wait tool, and the model must support async tools.